# Reaching strangers with a plugin, including free users

Ben's company makes scheduling software, and he wants customers he has never met to discover its Claude plugin on their own. Many of them use Claude's Free plan, so he wonders what they will get.

Publishing to Anthropic's directory is the route for public discovery. He submits the plugin from the developer portal at https://claude.ai/directory/manage. Once listed, people on Free, Pro, Max, Ultra, Team and Enterprise plans can find it and add it on claude.ai.

Cowork and Claude Code are narrower: only people on paid plans can also add the plugin in Cowork and use it in Claude Code. Ben's Free-plan customers will use it on claude.ai, so he tests carefully there, knowing chat ignores local MCP servers.